Holding the S3 bucket and KMS key brings two roles under Enterprise Frontier Safeguards (EFS) on Amazon Bedrock: the holder's bucket stores the end customer's data, and the holder reviews Safety Cases. The platform, a company serving Claude to its own end customers through Bedrock, decides for each eligible end customer whether it or that customer is the holder. End customers who are not eligible fall outside this choice. Their data goes to Amazon's storage, and Amazon reviews their Safety Cases.